**`claude remote-control`**

`claude remote-control`, alias `claude rc`, starts a Remote Control server, which lets a user control Claude Code from claude.ai or the Claude app. The command runs in server mode, meaning that no local interactive session opens.

```
claude remote-control --name "My Project"
```

Sessions that the server was serving can be brought back after the server has been stopped.